**Inherited a service with an unlabeled Claude API key. Can a response reveal its workspace?** *It's getting rate limited, and nobody remembers where the key came from.*

Yes. Log the `anthropic-workspace-id` header from a Claude API response. It carries the ID of the workspace that your API key resolved to, which is the workspace the request counted against. It works the same way when the request authenticates with an access token. The ID is useful next to the `anthropic-ratelimit-tokens-*` headers, which show the most restrictive limit currently in effect. If that limit is an exceeded workspace per-minute token limit, `anthropic-workspace-id` tells you which workspace is involved.